Two actions in a Claude Enterprise organization are limited to the primary owner where analytics is concerned: switching on the Analytics API and creating the keys for it. The key that results is made in claude.ai, belongs to the Enterprise Admin API key type, and has the scope `read:analytics`. Known as an Analytics API key, it authenticates calls to the Claude Enterprise Analytics API.